**Q: I'm new to Claude Managed Agents and a bit nervous about a long questionnaire. How does the launch-your-agent interview actually start, and do I get to sign off on the design?**

It starts lightly. Anthropic's launch-your-agent skill for Claude Code tells Claude to open with a warm welcome, 2–3 examples and an open question, and to let you explain your idea before steering. Boundaries (what the agent must never do) are raised only in context. After the iterative interview, Claude reads the design back as a brief with three parts: a table of the primitives the agent uses, a v1/v2 section for later versions, and a table of eval cases. You approve that brief via AskUserQuestion.